**Fetching a deployment with AWS credentials**

A team holding an AWS access key, secret key and session token can read a Claude Managed Agents deployment (beta; an agent configured to run autonomously) by letting curl sign the call. The `--aws-sigv4` option names the region and service, `--user` carries the key pair, and `anthropic-workspace-id` identifies the workspace.

```bash
curl https://aws-external-anthropic.$AWS_REGION.api.aws/v1/deployments/$DEPLOYMENT_ID \
    -H 'anthropic-version: 2026-10-21' \
    -H 'anthropic-beta: managed-agents-2026-04-01' \
    --aws-sigv4 "aws:amz:$AWS_REGION:aws-external-anthropic" \
    --user "$AWS_ACCESS_KEY_ID:$AWS_SECRET_ACCESS_KEY" \
    -H "x-amz-security-token: $AWS_SESSION_TOKEN" \
    -H "anthropic-workspace-id: $ANTHROPIC_AWS_WORKSPACE_ID"
```

This is the Get Deployment request as made on Claude Platform on AWS.